**Do I end up with anything usable after Claude Academy's course for scientists, or is it just reading?**

You build three things in "AI Fluency for Scientists (beta)". One is a workspace where Claude already knows your research, so you stop explaining it every time. Another is an agent that finds the new papers in your field and reports to you every week. The third is a five-task benchmark, a small test set of your own that shows whether a new model is better at your work. Most of the 40 lessons are hands-on exercises in Claude. The course gives no completion badge.